**Echoing `thinking` blocks in Claude Opus 5.6 tool use**

`thinking` blocks in an assistant message from Claude Opus 5.6 must travel back to the Messages API untouched when your application returns tool results. Send the assistant message exactly as it arrived, and keep the `thinking` blocks that are empty. The API returns a 400 error if thinking blocks were edited, put in a different order, or partly dropped.